**Sending only the new message on follow-up calls**

A Claude API client can drop the system prompt, tools, and prior turns from follow-up requests if the server already holds the conversation. Setting that up takes one complete opening request, which also asks the API to create the stored conversation. After that, every request carries just its new messages and points to the response before it by ID. This is how message threads are used, through the `thread` field, shown here in Python with `previous` as the last response:

```python
first = {"system": system, "messages": history, "thread": {"type": "create"}}
later = {
    "messages": [new_message],
    "thread": {"type": "continue", "previous_message_id": previous.id},
}
```